"Meetings fail in our app," a freelance developer writes to a consultant. His client ships a phone app, a desktop app and a website, and the message doesn't say which one is failing.

The consultant follows the Meeting SDK triage intake from the Zoom plugin, a partner-built Claude plugin in the anthropics/knowledge-work-plugins repository. Its first step is to establish which Zoom Meeting SDK and which platform are involved. The platform is one of eight: `web`, `android`, `ios`, `react-native`, `electron`, `windows`, `macos` or `linux`. The step also asks for the exact SDK package and version, and for the Zoom client version if that is relevant.

Her reply therefore asks the developer to pick a platform from that list, give the precise package name and version number, and add the Zoom client version where it bears on the problem.